# Worked example: trimming the skill list in Claude Code

Priya's repository has two skills she wants out of the way. `legacy-context` is rarely relevant, so Claude needs only its name. `deploy` should not surface at all. She would rather not touch either skill's `SKILL.md` file.

The `skillOverrides` setting fits. It maps skill names to one of four values, and Claude Code applies each value both to the skill list given to Claude and to `/` autocomplete. With the key unset, all skills behave as `"on"`.

- `"on"`: visible to Claude, and `/name` can be typed.
- `"name-only"`: Claude gets the name but not the description.
- `"user-invocable-only"`: hidden from Claude, while `/name` can still be typed.
- `"off"`: hidden from Claude, with `/name` removed from autocomplete.

Matching her needs to the list gives:

```json
{
  "skillOverrides": {
    "legacy-context": "name-only",
    "deploy": "off"
  }
}
```

After this change, `legacy-context` appears to Claude by name alone, and `deploy` is absent from both Claude's list and the `/` suggestions. Had Priya wanted to keep running `/deploy` herself while hiding it from Claude, `"user-invocable-only"` would have been the value to use.

She can put the block in a user, project, local, or managed settings file. Making the same choices in the `/skills` menu is another route, and the menu writes them to `.claude/settings.local.json`.

A third skill comes from a plugin she installed from a marketplace. An override entry would not apply to it; such skills are managed through `/plugin`.